A business owner may already know the people at a company even when research turns up no name for them. On that reasoning, a good-fit company with a missing contact stays on the lead list, and its contact is marked unknown instead of the row being removed. Claude receives this instruction from lead-finder, the skill in Anthropic's Small Business plugin that sources look-alike companies.